# Troubleshooting: `404` errors from the Admin API for project tags

Project tags, a beta feature of the Claude Admin API, set a value for a tag key on a project. A `404` from these endpoints has several possible meanings. Like most errors other than `400` and `403`, it arrives without the `details` object in which many `400` and `403` errors name their cause, so the diagnosis depends on which requests fail.

**Symptom: every request returns `404`.**
List your organization's tag keys, using the same Admin API key and the same headers as the failing requests. If that call also returns `404`, the endpoints aren't available to the request. Three causes are worth checking:

1. The beta header is missing. Its value is `ce-project-tags-2026-10-09`, and it belongs on every project tags request.
2. The Admin API key belongs to a parent organization. Switch to a key from the organization that holds the projects.
3. Your organization doesn't have access to project tags.

**Symptom: a request for one project or one tag key returns `404`.**
The API can't find that project or tag key. Check the ID that you sent.

**Symptom: a project created moments ago returns `404`.**
This can happen for a short time after creation. Send the request again from your own code, because the SDK doesn't retry it for you.

The newly created project is the only case in which resending is the right response to a `404` for a project. Don't retry any other `404` error for a project.